**We built our own internal web app, and it's behind a login. Surely Claude can't automate something homegrown like that?**

It can. With Claude in Chrome, which lets Claude read, click and navigate pages in Chrome, anything with a browser interface becomes scriptable, and that includes web apps behind a login and tools your own team built. The condition is that you are already signed in, since Claude can't log in to a tool for you. Once you are, describe the job in plain language. A request can look like this:

"Open the procurement system, find every PO from our top ten suppliers in Q3, and pull the line items into a spreadsheet."

Claude in Chrome asks before sensitive actions by default, so you can approve or deny each.